`BetaFallbackState`, exported by the `anthropic` Python package, lets later turns skip a Claude model that already declined. It belongs to client-side fallback, the beta SDK middleware that retries refusals, and it stores the model that took over. Each conversation gets its own object, used on every request. Below, `client` has the middleware installed:

```python
from anthropic import BetaFallbackState

state = BetaFallbackState()

with state:
    response = client.beta.messages.create(
        model="claude-opus-5-5",
        max_tokens=1024,
        messages=[{"role": "user", "content": "How do I prevent buffer overflows in C?"}],
    )
```